User templates in Zoom Contact Center can be fetched, created, updated and deleted through four APIs. According to the classic OAuth scope list in the Zoom plugin for Claude (anthropics/knowledge-work-plugins), creating, updating and deleting a template are associated with `contact_center_user_template:write:admin`, while Get a user template is associated with the viewing scope, `contact_center_user_template:read:admin`.